Museum audio tours run long, and the team behind one tour app has been gluing cut-off narrations together by hand. Their backend reaches Claude through Amazon Bedrock (bedrock-runtime), and they ask which models can pause a narration and finish it in a second call.

That capability is Resumable Messages, in which a paused response comes with a resumption token that a later request sends back so Claude continues. For the Messages API on Amazon Bedrock (bedrock-runtime), it is a beta covering eleven models: Claude Fable 5.2, Claude Fable 5.1 and Claude Fable 5; Claude Mythos 5.2 and Claude Mythos 5.1; Claude Opus 5.5, Claude Opus 5 and Claude Opus 4.8; Claude Sonnet 5.5 and Claude Sonnet 5; and Claude Haiku 5.5.

Two limits apply to every one of them. The calls must go through InvokeModel, since Converse is not supported, and the feature is unavailable in AWS GovCloud.